A 33-millisecond sleep separates frames in the virtual share loop that the Zoom plugin (anthropics/knowledge-work-plugins) shows for the Zoom Meeting SDK on Windows. Each pass takes a BGR frame, turns it into YUV420 using OpenCV's `cv::cvtColor` with `cv::COLOR_BGR2YUV_I420`, and measures the converted data by multiplying `yuv.total()` by `yuv.elemSize()`. The buffer, dimensions and length then go to the share sender's `sendShareFrame` method.

```cpp
cv::cvtColor(frame, yuv, cv::COLOR_BGR2YUV_I420);
int frameLen = yuv.total() * yuv.elemSize();
share_sender_->sendShareFrame(buffer, width, height, frameLen);
```